Before approving a pilot, a startup CTO asks what it might cost to let a mid-tier model occasionally ask a stronger one for guidance. He wants a real data point to look at.

The feature is the advisor in Claude Managed Agents (beta header `managed-agents-2026-04-01`), a more capable model that the working model consults mid-turn. The Claude Cookbook advisor example, published July 23, 2026, recorded one run in which an agent designed a refunds API. Its single consultation, on a thread reporting the model `claude-opus-5`, used 603 input and 2,468 output tokens and cost $0.07. The session totaled 15,553 input and 8,491 output tokens and cost $0.21 with the advisor included. Those figures describe that one run. Advisor tokens bill in addition to the working model's and have no per-consultation cap, so the example also set a session budget as a ceiling.